**One ineligible feature doesn't affect the others**

An organization can keep using its ZDR eligible (zero data retention eligible) Claude API features as before while it also uses a feature that holds conversations server-side. That feature, message threads, is in beta and is not ZDR eligible itself. Its storage is limited in four ways: the thread exists only in memory, a server-managed key encrypts it, durable storage never receives it, and the API deletes it within 1 hour of the last time it was used.